Supermetrics Studio was a recent Supermetrics product release at the time of Anthropic's case study on the company. It turns marketing analysis into something that clients can share and edit. The next step that Supermetrics planned was for customers to be able to monitor performance across every channel, form recommendations and act within guardrails that the marketer sets, rather than Claude waiting to be asked.